**What Plan Mode does in Claude Code**

Plan Mode in Claude Code takes your prompt and investigates it without editing your source files. Claude reads files and runs shell commands in order to analyze your codebase and research the implementation you suggested. The mode is therefore not limited to reading: shell commands do run as part of the analysis, while source files stay unedited. It is available from the Shift + Tab menu.